**Resending the same definition for a university timetable**

Building a term's timetable takes an agent hundreds of round trips through desktop scheduling software, and the same tool definition travels with each one. Its developer wants that unchanging part cached and is unsure whether to mark individual actions.

With Claude's computer use toolset on the Claude API, the prompt caching breakpoint for the definition goes on the toolset entry itself. There, `cache_control` is entry only, so it doesn't go on a member tool:

```json
{
  "type": "computer_toolset_20260801",
  "cache_control": { "type": "ephemeral" }
}
```

Breakpoints in the conversation have their own rule. Claude often returns several computer actions in one turn, called a batch action. A breakpoint set on any `tool_use` or `tool_result` block in such a batch takes effect at the end of that batch.